**I figured I'd rotate the sample server API key first and dig through logs for abuse afterwards. Good order? Self-hosted Claude Managed Agents.**

Reverse it. The restart that applies the new key erases the logs you need to check for misuse, so save them before you restart.

Kubernetes:

```bash
kubectl -n cma-server logs -l anthropic.com/role=server --prefix --tail=-1 > incident.log
```

Docker Compose, from the running release's Compose directory:

```bash
docker compose logs --no-color > incident.log
```

Because the sample value `<pick-a-strong-server-api-key>` is publicly known, someone else may have used it. Revoke any environment key that you don't recognize, and check your agents and vault credentials for changes. The documentation in the new release's archive lists further checks for a leaked key.